**One chat fails while the others are healthy**

Imagine a service running many chats on `claude-sonnet-5-5` through the Claude API, and one is rejected because text ahead of a thinking block was edited. The others should stay strict. Only the rejected chat changes mode: record the error, send the request again once, and persist the new mode so each later request in that chat uses it.

```json
{
  "thinking": {
    "type": "adaptive",
    "block_binding": {
      "prefix_mismatch_behavior": "drop_block"
    }
  }
}
```

This pattern assumes all requests carry the beta header `anthropic-beta: thinking-binding-controls-2026-08-01` and begin with `"error"`, which surfaces the failure on every model as the 400 "bound to a different conversation" error.